**Exa Deep Research: a textbook overview**

Exa Deep Research is a plugin listed in the Claude marketplace, at claude.com/marketplace/plugins/exa. The one-line summary on that listing reads: "Exa web search, content fetching, and multi-step research via MCP tools and skills."

That sentence names three kinds of work. The first is web search, which the plugin supplies through Exa AI. The second is getting hold of content, which the listing calls "content fetching" in its summary and "content extraction" in its longer description. The third is research that proceeds over several steps. The summary describes it as "multi-step research", while the longer description uses the term "deep research", the phrase that also appears in the plugin's name.

The same sentence names two means of delivery. Exa Deep Research reaches its users as MCP tools and as skills, and the longer description refers to the latter more specifically as "research skills".

As for the subjects covered, the marketplace listing says that these tools and skills serve comprehensive web search, people discovery, company research and academic papers. It closes the list with "and more", so the four named areas are presented as examples of the plugin's range and not as its limit. This account of scope is the listing's own claim about the plugin.